**Q: We have zero data retention for Claude Code. That means Anthropic doesn't hold on to our Security posture attestations, doesn't it?**

It does hold them. Under zero data retention (ZDR) for Claude Code, Anthropic stores both parts of an attestation made on the Security posture page in claude.ai: the fields, such as the control and its value, and the comment, the written answer saved with it.

Attestations are also stored under customer-managed encryption keys (CMEK) and on a HIPAA-ready Enterprise plan. None of these three data-handling settings shortens the time for which Anthropic keeps the fields or a saved comment. The usual rule still governs: storage lasts until someone clears the attestation or Anthropic deletes it along with your organization.